A consultant inherits a file-sync product that supports several ways to log in. Before deciding what a stranger on the network can touch, he needs to know exactly where a stranger stops being one.

Step 2 of the Early Reachability Audit, in Anthropic's Claude Security plugin, recovers the boundaries from the code. Claude is told to locate the authentication decisions, meaning the exact code locations where an unauthenticated peer becomes authenticated. It records one location per mechanism, each with file:line. Everything executable from input acceptance to that point, including the authentication code itself, counts as pre-authentication.

The same step covers the interaction boundary. For client or agent targets, Claude records which input paths run with zero victim interaction, along with the receiving code. For the sync product, the consultant would get a file:line for each login mechanism and the client code that handles data on arrival.